**Do I have to regex the message text to learn which value a Claude Tag API error is complaining about?**

Not for these codes. The Claude Tag API (beta, Claude Enterprise only) puts the relevant values in `error.details`, next to `error_code`:

| `error_code` | Field in `error.details` |
|---|---|
| `repository_read_only`, `repository_writable` | `repositories` |
| `repository_renamed` | `current_names` |
| `plugin_not_available` | `plugin_ids` |
| `credential_already_exists`, `credential_host_in_use` | `credential_id` |

`credential_id` identifies the credential in the Bundle that conflicts with your request. `current_names` works a little differently from the rest: `repository_renamed` means that an entry you added is a renamed repository's former name, and this field gives the name to put in its place before you send the list again.